Some quality steps go undone even though nobody disputes them, because the moment they are needed is the moment everyone in the plant is occupied. Anthropic's Claude for Manufacturing plugin names two such steps: searching for earlier occurrences of a defect, and handling a nonconforming part that has reached a customer. Its answer is to automate the pair, as described in the recurrence and escape reference of the `ncr-writeup` skill (NCR stands for nonconformance report), found in the GitHub repository anthropics/claude-plugins-official.